If your `~/.zshrc` or another shell startup file is a symlink, expect to add `~/.local/bin` to PATH by hand after installing Claude Code on macOS or Linux. Users whose shell is not Bash, Zsh or fish, such as Nushell, are in the same position and use their shell's own configuration syntax, then restart the terminal. Both conditions, another shell and a symlinked startup file, belong to the setups where the Claude Code installer makes no PATH change.